Gate B of Anthropic's k12-check-for-understanding skill (repository anthropics/k12-teacher-skills), which tests whether each distractor is reachable, begins with computing the actual quantities in the stem, the question text. Claude works from the numbers as written rather than as intended: first differences, ratios column by column, totals and plotted coordinates. A few lines of Python run with this command will do:

```
python3 -c
```

The skill explains that a stem usually carries the property it was chosen for and also one that wasn't intended.